Dmitri, an engineer at a logistics company, wrote the MCP server that his employer wants listed in Claude's catalog. He is a regular member of the company's Claude Team organization and assumes he can hand it in himself.

On his plan, that job belongs to someone else. Anyone on a paid Claude plan can submit an MCP server to the Claude Connectors Directory, the catalog of connectors that work across Claude products. On Team and Enterprise plans, however, an Owner submits, and role and organization requirements apply. Dmitri can review the submission guidelines and make sure the server meets security and compatibility standards, then ask an Owner of his organization to submit it for review through the developer portal at claude.ai/directory/manage.